**Does Anthropic ship a separate async library for Java, or is there a futures-first client in the normal SDK?**

The Anthropic Java SDK includes one. Build an `AnthropicClientAsync` through `AnthropicOkHttpClientAsync`, and calls are asynchronous without an `async()` step:

```java
import com.anthropic.client.AnthropicClientAsync;
import com.anthropic.client.okhttp.AnthropicOkHttpClientAsync;
import com.anthropic.models.messages.Message;
import com.anthropic.models.messages.MessageCreateParams;
import com.anthropic.models.messages.Model;
import java.util.concurrent.CompletableFuture;

AnthropicClientAsync client = AnthropicOkHttpClientAsync.fromEnv();

MessageCreateParams params = MessageCreateParams.builder()
    .maxTokens(1024L)
    .addUserMessage("Hello, Claude")
    .model(Model.CLAUDE_OPUS_5_6)
    .build();

CompletableFuture<Message> message = client.messages().create(params);
```

The options match those of the synchronous `AnthropicClient`. What changes is the return type: most methods, though not all, give back a `CompletableFuture`. If only a few calls need futures, the synchronous client's `async()` method covers those.